**So if shoppers ask about a size that's unavailable and never get an answer, the Chatway plugin for Claude can dig those chats up for me. Have I got that right?**

You have. The Shopify Customer Support by Chatway plugin includes `chatway-shopify-pre-purchase`, a skill that finds unresolved Shopify pre-purchase questions in Chatway. Product variants, with unavailable sizes as the listed example, are one of three topics it names; the other two are Shop Pay and discount codes. The skill also does more than find these questions. It groups them by what is blocking the customer, and it drafts follow-ups.